A standing design review question for people who build AI agent systems, Anthropic suggests, should be the "impossible vs. tedious" test. The same audience of architects and engineers is told to begin at the Foundation tier of a three-tier framework, validate the controls they have put in place, and move up the tiers as deployments grow. Anthropic notes that threats will evolve and that defenses should do the same. The advice appears in the guide "Zero Trust for AI Agents".